At an advertising agency, a developer builds a notifier that announces when someone relabels a claude.ai chat. The events arrive, but each shows only an identifier beginning with `tkey_`, and he is keeping a hand-typed table to translate them.

Those events are `claude_chat_tags_updated` activities in the Compliance API's Activity Feed. They concern chat tags, the key and value labels available to eligible Claude Enterprise organizations. The activity lists the IDs of the tag keys that changed, with the prefix `tkey_`. It never contains a tag key's text or a value.

He can replace the table with a lookup: get the tag key by its ID, using an Enterprise Admin API key that has the `read:project_tags` scope. For current values, List chats and Get chat messages return a `tags` object such as `{"cost_code": "CC-4410"}`. Those chat endpoints require a Compliance Access Key.